**Q: A coworker mentioned an August cutoff for thinking-block errors on the cloud platforms. What's the exact rule?**

The date is August 31, 2026, and it covers Amazon Bedrock and Google Cloud Vertex AI. It concerns the preserved-thinking check, which fails when a replayed `thinking` block no longer matches the system prompt, tools and messages that produced it.

The rule applies to Claude Fable 5.1, Claude Opus 5.5, Claude Sonnet 5.5 and Claude Haiku 5.5 when the request leaves `prefix_mismatch_behavior` unset. Accounts and projects that first used Claude on those platforms on or after that date get the 400. Earlier accounts and projects might or might not get it, so an older start date is not an exemption.